**Questions and answers on the `zoom-general` use-case index**

*Where is the index, and what does it contain?*
It appears as the "Complete Use-Case Index" in the `zoom-general` skill, which belongs to the partner-built Zoom plugin in the GitHub repository anthropics/knowledge-work-plugins. It links to guides in the skill's `use-cases/` folder, with a one-line task description for each. A typical entry reads:

```
- [Meeting Bots](use-cases/meeting-bots.md): build bots for meeting join, capture, and real-time analysis.
```

*Which guides put a Zoom meeting inside my app?*
"Embed Meetings" is the general one. "Web SDK Embedding" targets browser-based web apps, "Electron Meeting Embed" targets Electron desktop applications, and "React Native Meeting Embed" places the Meeting SDK in React Native apps. Anyone unsure whether to embed can consult `use-cases/meeting-links-vs-embedding.md`, which weighs `join_url` distribution against SDK embedding.

*And the reverse, my app inside Zoom?*
That is the territory of Zoom Apps. "In-Meeting Apps" builds apps that run directly inside meetings and webinars, "Collaborative Apps" builds shared in-meeting state and interactions, and "Immersive Experiences" creates custom in-meeting visuals with the Layers APIs.

*How do I get live content out of a meeting?*
"Real-Time Media Streams" consumes live media and transcript streams via RTMS. Bots are another option: besides "Meeting Bots", the index has "Transcription Bot (Linux)", which runs Linux meeting bots for live transcription workloads.

*What if the audio is already in files?*
"Scribe Transcription Pipeline" uses AI Services Scribe, both for transcribing a file on demand and for processing archives in batch.